ZDR, short for zero data retention, applies to structured outputs on Claude Platform with an eligibility of "qualified." Structured outputs is the feature that makes Claude's response follow a JSON schema sent with the request. Under the qualified terms, the developer's prompts are not stored, and neither are Claude's outputs. The JSON schema is the only item cached, and it stays cached for up to 24 hours since it was last used. Restrictions apply to Covered Models.